# Key terms in Claude Opus cyber defense, with partner examples

These entries follow Anthropic's May 21, 2026 article "How our partners are putting Opus to work for cybersecurity".

**Offensive testing.** A team attacks its own systems the way an adversary would. The purpose is for defenders to find the exploitable paths first.

**Penetration testing (pentesting).** This is a form of offensive testing in which a tester tries to break into a system. Palo Alto Networks reported that, in internal testing with Claude Opus, it completed the equivalent of a year's worth of penetration testing effort in under three weeks.

**The gap between finding and fixing.** A discovered vulnerability stays open until it is fixed. Anthropic said much of vulnerability exposure lives in this interval, and it named four things that take time there: triage, prioritization, patch testing, and cross-team handoffs. Rachel Jin, Chief Platform and Business Officer, Head of TrendAI, described the shift this way: "As AI accelerates vulnerability discovery, the real challenge for defenders becomes remediation at scale."

**Virtual patching.** A protective measure blocks exploitation of a flaw while the flawed code itself remains unchanged. TrendAI Vision One draws on vulnerability research assisted by Claude Opus to help enterprises across 185 countries identify exposure and mitigate risk in this way.

**Coordinated disclosure.** A flaw is reported to the vendor so that a fix can be prepared before details become public. Validated findings from TrendAI's Opus-assisted research also flow into the TrendAI Zero Day Initiative for coordinated disclosure, which helps protect at-risk systems up to 96 days before a vendor patch is available.